**Q: First time with the Zoom Video SDK for Web. What calls do I make, and in what order, to get from nothing to video on the page?**

The quick start in the Zoom plugin's `video-sdk/web` skill has six steps: create the client, initialize it, join the session, get the media stream, start video and audio, and attach the video to the DOM. `ZoomVideo.createClient()` is a singleton, so it returns the same instance.

```javascript
const client = ZoomVideo.createClient();
await client.init('en-US', 'Global', { patchJsMedia: true });
await client.join(topic, signature, userName, password);
const stream = client.getMediaStream();
await stream.startVideo();
await stream.startAudio();
const videoElement = await stream.attachVideo(userId, VideoQuality.Video_360P);
document.getElementById('video-container').appendChild(videoElement);
```

Keep `getMediaStream()` after the join, because it returns undefined when called earlier.